A debug statement that prints a whole claimed work item can put a credential into your logs. Copying that credential onto a volume several sandboxes share, or building it into an image, breaks the handling rules as well. In a self-hosted Claude Managed Agents environment (beta), this value has one proper destination: the sandbox serving the session it belongs to. It is the per-session `secret` that a work item can carry, which C# and Go spell `Secret`.